Your Anthropic account team needs to hear from you after you link cloud accounts for the purpose of sending user profile IDs. You complete the link itself in Anthropic's Verification Portal, from the organization that creates your user profiles. When that is finished, tell the account team which accounts or projects you linked.